One Tuesday no brief appears in the team channel, and a QA engineer fears that the day's items were marked as delivered and are now lost. She checks the run records of the Daily brief quickstart (anthropics/claude-quickstarts), which `scripts/run.sh` prints from the state store, and finds this:

```
status: held
```

A held record means that the post could not reach its destination. By design, nothing else in the state store changed. That store, `/mnt/memory/state/`, also holds the agent's bookmarks, ledger and notes, so these stand as they did before the run. The behavior matches the design of this Claude Managed Agents deployment, in which the post is confirmed before anything is recorded. Her task is to find out why the destination was unreachable.